A draft plan saved under a client's name, before the advisor has considered it, looks like the recommended path. For that reason the current-against-proposed performance comparison in Claude for Financial Advisors waits for the advisor. The close of Step 6 (output) offers it, acceptance triggers it within that session, and a refusal ends the offers. An advisor who declines still gets the allocation Before / After, since that comes from Step 4's calculations and requires nothing to be saved. The on-request comparison is Step 4b of the portfolio-rebalance-review skill.